**Q: I assumed that with GoVola, the flight plugin for Claude, any price advantage ends once the ticket is booked. Is that right?**

Not according to GoVola. Its listing in the Claude marketplace on claude.com says users can be refunded when the ticket price falls, and that this applies even after the booking has been made. The headline on the listing reads: "Search for the best flight offers and get refunded if the ticket price drops even after you book." So the refund depends on one stated condition, a drop in the ticket's price, and having already booked does not rule it out. This is GoVola's own claim about its service, made on its marketplace page.